**Disabling Google Workspace connectors**

Organization settings > Connectors is where Owners and Primary Owners on Claude Team and Enterprise plans can disable Google Workspace connectors for their whole organization. Individual users can also disable specific tools from the chat interface by clicking the plus sign, hovering over "Connectors," and toggling a connector such as Gmail or Google Drive off.